A team comparing token logs from a Claude API application may find that thinking consumption rises on some calls and falls on others. Such variation is expected when Claude sets its own thinking allocation dynamically, because usage then differs from request to request. The mode of thinking that works this way is called adaptive thinking.